# Code review: adopting version 1.5.0 of the Anthropic PHP SDK

The pull request raises the project's minimum version of the Anthropic PHP SDK to 1.5.0, released on 2026-11-04, and rewrites an error handler:

```php
try {
    // call the API through the SDK
} catch (APIStatusException $e) {
    var_dump(
        $e->getType(),
        $e->getAPIMessage(),
        $e->getErrorCode(),
        $e->getDetails(),
    );
}
```

**Comment 1: the version floor is correct.** All four methods called on `APIStatusException` here were added in 1.5.0, so the handler would fail on 1.4.0 or anything older.

**Comment 2: consider narrower catches.** The same release added exception classes for HTTP statuses and for API error codes. Where the app reacts to one particular failure, catching the matching class reads more clearly than branching inside this block. Version 1.5.0 also added error details types and new error type values, so any list of error types kept in the app should be rechecked.

**Comment 3: the workspace lookup can be simpler.** The description says the job lists workspaces and then discards all but a few known ones in PHP. Listing workspaces gained an `ids` filter in 1.5.0, which fits this case. The list call has also accepted an `include_default` parameter since 0.55.0 (2026-10-06), so confirm whether the job should pass it.

**Comment 4: the Foundry deployment benefits too.** One service in this project uses the SDK's Foundry client. Files and skills were added to that client in 1.5.0, so the new floor makes them available there.

Approved once comment 3 is addressed.